**Share with groups (Claude Enterprise)**

Share with groups is a setting under Policy in Organization settings on Claude Enterprise plans. It lets members share skills and plugins they made with user groups, in addition to specific people. It depends on Skill sharing, the setting for sharing with individual members, which must be on as well. Where Policy is its own page in Organization settings, the switch is named Members can share plugins with groups. Members with custom roles also need two role capabilities: Share skills and plugins with org members, and Share skills and plugins with groups.